# Troubleshooting: `pip` keeps installing a 0.x release of the `anthropic` Python SDK

**Symptom.** A container build installs `anthropic`, and the installed version is still 0.x even though 1.x is published:

```bash
python -c "import anthropic; print(anthropic.__version__)"
```

**First suspect: the interpreter.** Version 1.x of the `anthropic` Python SDK requires Python 3.10 or newer. Under Python 3.9, `pip` goes on resolving the last 0.x release. The application keeps working on that release, so nothing fails to signal the mismatch until the project moves to a newer Python.

Look for 3.9 in each place a project can record it:

- a `python:3.9` base image in the `Dockerfile`
- `requires-python = ">=3.9"` in the manifest
- trove classifiers (the package metadata labels that list supported Python versions)
- a `3.9` entry in the CI matrix
- tox or nox environments

Each of these has to rise to 3.10 or later before the project adopts 1.x. Dropping 3.9 is a decision for the project's owners, so propose it as its own change.

**Second suspect: the requirement or the lockfile.** Rewrite the `anthropic` requirement in the style the file already uses. A range becomes `anthropic>=1,<2`. A compatible-release pin becomes `anthropic~=1.0`, or `^1.0` in Poetry. An exact pin becomes `anthropic==<latest 1.x>`, with the newest published 1.x number filled in. Then regenerate the lockfile with the project's own tool: `uv lock`, `poetry lock`, `pip-compile` or `pipenv lock`.

**Not the cause: Pydantic.** A project on Pydantic v1 does not have to migrate first, because SDK 1.x supports both Pydantic v1 and Pydantic v2.